Someone who wants to build and improve Voiceflow agents while working in Claude can do so in two steps: first connect Claude to Voiceflow, then work on the agents with shared product guidance. The tool that offers this sequence is the Voiceflow plugin, which appears in the Claude plugin marketplace on claude.com. Its listing describes connecting as the first step and agent building and improvement as what follows.